**Cody and Codebase-Aware Assistance**

Sourcegraph is a code intelligence company whose tools let developers search and navigate code across an entire codebase. In 2023 it introduced Cody, an artificial intelligence (AI) coding assistant meant to help developers both write code and understand it faster.

Cody works from the whole project. It analyzes the entire codebase so that its chat and other tools are context-aware, meaning that they take the full scope of the project into account and do not rely on isolated snippets of code. Beyang Liu, Sourcegraph's Chief Technology Officer and cofounder, summarized the aim by saying that "Cody accelerates the inner loop of software development." He listed inline completions, codebase-aware chat, inline editing, and tools that relieve some of the day-to-day burdens that developers carry.

Anthropic's case study on Sourcegraph singled out two features to which the Claude 3 model family was integral. The first was chat, where a developer asks a question about the entire codebase and receives an answer, which helps with resolving issues quickly and understanding complex code interactions. The second was custom commands, through which a developer asks Cody to carry out a specific task, such as refactoring code or generating documentation.

An assistant that draws on a whole codebase depends on how well its model handles a large amount of context. The case study credited Claude 3 Opus with near-perfect recall accuracy and said that this gave Cody users even better results, because Cody could understand large amounts of code context without missing key information.